**Making category definitions easier for Claude to interpret**

A classifier prompt has to convey what each category means in a form the model can interpret easily. For its simple classifier, the Claude Cookbook guide "Classification with Claude" (May 19, 2024, Python, model `claude-haiku-5-5`) wraps each insurance category's name and description in tags for that reason. The technique is not specific to classification; it is a general prompting strategy for Claude, namely encoding information in XML format.

```xml
<category>
<label>Claims Disputes</label>
<content> Complaints about denied or underpaid claims Requests for reconsideration of claim decisions Inquiries about appealing a claim outcome
</content>
</category>
```